**Reviewing a pull request for our Claude Enterprise MCP tunnel. It adds `upstream.allowed_ips` with only `100.64.12.0/22`. Our other MCP servers are on 10.x and 192.168.x addresses. Approve?**

Not as written. Without that field, `mcp-proxy` (the tunnel stack's proxy) can connect to three default IPv4 ranges: `10.0.0.0/8`, `172.16.0.0/12` and `192.168.0.0/16`. A custom list replaces all three, so this change would leave your existing servers outside the allowed ranges. Ask the author to list each private range that's still in use:

```yaml
upstream:
  allowed_ips:
    - 10.0.0.0/8
    - 192.168.0.0/16
    - 100.64.12.0/22
```

`172.16.0.0/12` can stay off the list if none of your MCP servers use it.